Claude Fable 5 gains on Claude Opus 4.8 at both ends of the specification spectrum. Where a problem is complex and well specified, its first-shot correctness is better, meaning that its first attempt is more often right. Where a request is ambiguous, it also does well: handed a complex, multithreaded request and asked to determine the next steps, Claude Fable 5 performs well.